So that each component of a new Claude Code plugin follows best practices, the plugin-dev workflow tells Claude to load the relevant skill first and implement afterward. Hook work begins with hook-development, settings work with plugin-settings, agent work with agent-development, Model Context Protocol integration with mcp-integration, and skill writing with skill-development. The legacy `commands/` layout has command-development as its match, but Claude is to take that route only on an explicit request from the user. This load-first rule heads Phase 5, Component Implementation, of the `/plugin-dev:create-plugin` command.